**Where the refusal note goes**

A lab-supply ordering agent on Claude Opus 5.6 had issued two tool calls when a safety classifier ended its turn with `stop_reason: "refusal"`. Neither call ran. The developer wants to continue the conversation with a note explaining that a classifier stopped the response and that the stop should be assumed right.

Placement depends on what the history keeps:

- **Stopped response kept:** send a `user` message after it. Open that message with an error `tool_result` block for each tool call that didn't run, two in this case, and put the note after them.
- **None of it kept:** add the note as a `text` block at the end of the last `user` message.

Either way the note travels in a `user` message. A conversation that still contains the refused request can be refused again until its context is reset.